Last week Amara, a release manager at a game studio, moved a GitHub workflow over to short-lived tokens. She left the old key in the step as a backup, and now wonders which credential the job is really using.

It is using the old key. In the Claude Code Base Action (`anthropics/claude-code-base-action`), Workload Identity Federation trades the workflow's GitHub OIDC token for a short-lived access token, but a static credential takes precedence over it. If `anthropic_api_key` or `claude_code_oauth_token` is set alongside the federation inputs, federation will not be used. The README warns against setting either one there.

Amara's fix is to delete the static credential and keep only the federation inputs:

```yaml
- name: Run Claude Code with workload identity federation
  uses: anthropics/claude-code-base-action@beta
  with:
    prompt: "Your prompt here"
    anthropic_federation_rule_id: fdrl_xxxxxxxxxxxx
    anthropic_organization_id: 00000000-0000-0000-0000-000000000000
    anthropic_service_account_id: svac_xxxxxxxxxxxx
```

The job also needs the `id-token: write` permission.